For easier debugging, the maker of a stock-footage fetching agent has her click action return lines like "saved trace to /var/agent/run7/click.log". She then spots `claude-sonnet-5-6` receiving that directory name and asks whether the SDK masks paths anywhere in such text.

In the SDK browser toolset (beta, Python and TypeScript), local paths aren't hidden in any of these four places that a driver, the code operating the browser, writes to:

- a member's error text
- the line returned by an action such as `left_click`
- the error of a failed download
- the message of a dismissed dialog

Keeping paths out is the driver's job. She can send the trace location to her own log and return nothing from `left_click`. For failures, she can catch exceptions in the members and raise `ToolError` (throw it in TypeScript) with text she wrote herself.